`tags[0]`, the first entry of the `tags` list on a `results.jsonl` row, is the primary grouping key in a `/claude-api build-eval` report for a Claude app. It might be a topic, task type or difficulty bucket, and it turns into a section header in the eval table. Later entries appear as chips beside the prompt in both the eval and transcript views, which suits short labels like difficulty, source, user segment or language. Provenance IDs and raw annotator notes belong in `meta`, which is carried along and never displayed.

```json
{"tags": ["billing", "hard", "French"]}
```